**Triggering a Claude Code routine from CI without a client library**

A CI job or alerting webhook that needs to start a Claude Code routine (a saved configuration on Claude Code on the web) makes a plain HTTP call, as in this GitHub Actions step:

```yaml
- if: failure()
  env:
    ROUTINE_FIRE_URL: ${{ secrets.ROUTINE_FIRE_URL }}
    ROUTINE_FIRE_TOKEN: ${{ secrets.ROUTINE_FIRE_TOKEN }}
  run: |
    curl -X POST "$ROUTINE_FIRE_URL" \
      -H "Authorization: Bearer $ROUTINE_FIRE_TOKEN" \
      -H "anthropic-version: 2026-10-21" \
      -H "Content-Type: application/json" \
      -d "{\"text\": \"CI failed: $GITHUB_WORKFLOW run $GITHUB_RUN_ID on $GITHUB_REF\"}"
```

No SDK method is available for it. The experimental routine fire endpoint authenticates with a token tied to one routine, unlike Claude Platform authentication, and the SDK does not include it.